**Q: Could I create a Canopy project with the key "web2"? I assumed keys were any short alphanumeric string.**

That key would fail validation. `CreateProjectSchema` in the Canopy build plan, part of Anthropic's archived riv2025-long-horizon-coding-agent-demo repository, requires a `key` of 2 to 10 characters matching `/^[A-Z]+$/`, so only uppercase letters pass. The `name` is also required and must be 1 to 100 characters. An optional `color` has to be a six-digit hex code.

```typescript
name: z.string().min(1).max(100),
key: z.string().min(2).max(10).regex(/^[A-Z]+$/, 'Must be uppercase letters'),
color: z.string().regex(/^#[0-9A-Fa-f]{6}$/).optional(),
```

The full `ProjectSchema` builds on these Zod fields by adding a UUID `id`, an `issueCounter` defaulting to 0, `isArchived` defaulting to false and `settings` defaulting to `{}`.